`ANTHROPIC_COMPLIANCE_API_KEY` is the environment variable that holds the compliance API key in the example request for List local sessions (`GET /v1/compliance/apps/sessions/local`) in the Claude Compliance API. Its value is sent as a bearer token in the `Authorization` header:

```bash
curl https://api.anthropic.com/v1/compliance/apps/sessions/local \
    -H 'anthropic-version: 2026-10-21' \
    -H "Authorization: Bearer $ANTHROPIC_COMPLIANCE_API_KEY"
```

The key matters for the result as well as for access, because the endpoint lists local sessions across the organizations that this key may read.